**Fetching the next batch of external key configs**

When an organization has more external key configs than fit in one response from the Claude API, the remainder is retrieved page by page. Take the opaque value from the `next_page` field of the response you just received and append it to the following request as `?page=`. That optional query parameter, `page`, is how the beta List External Keys endpoint paginates. The first request leaves it out.

```
GET /v1/organizations/external_keys
GET /v1/organizations/external_keys?page=<next_page value from the previous response>
```